`@zoom/react-native-videosdk` is the package named in a Metro resolution error that the Zoom plugin's troubleshooting guide (anthropics/knowledge-work-plugins) explains. Metro, the React Native bundler, reports that the module cannot be found, and the error shows as a red screen in `src/App.tsx` or the startup bundle. The guide gives the root cause as a dependency that points to a relative local link (`../`), which does not resolve in a copied project layout.